`cache_control` on a system text block and a mid-conversation system message work together in one Anthropic Python SDK request. The marker `{"type": "ephemeral"}` makes the stable prompt cacheable through prompt caching. The system-role entry, added right after the newest user turn, delivers the new operator instruction without editing that prompt. `MODEL_ID` must be a model that supports mid-conversation system messages, and `history` holds the earlier turns.

```python
response = client.messages.create(
    model=MODEL_ID,
    max_tokens=16000,
    system=[{"type": "text", "text": STABLE_SYSTEM, "cache_control": {"type": "ephemeral"}}],
    messages=history + [
        {"role": "user", "content": user_message},
        {"role": "system", "content": "Terse mode enabled - keep responses under 40 words."},
    ],
)
```